**Spreadsheet macros and an estate agents' helper**

Two teams at one software company compare notes on their Claude-based products. The first lets office workers describe any script or fix they want and returns code with an explanation. The second is sold only to estate agents, who ask whatever they like and read Claude's reply unchanged. The second team assumes that its specialist audience puts it in a different category from the first.

Claude Platform assigns the labels promptable and non-promptable by what end customers can do, and both products land on promptable. A typical coding assistant lets end customers describe any feature, fix, or script and returns code and explanations. A typical general-purpose assistant lets end customers ask anything and returns Claude's answers as written, and that example explicitly includes an assistant built for one profession. Selling only to estate agents leaves the second product promptable.